**Q: Never used Anthropic's API before. What are the steps from an empty Go project to having a client object?**

There are three: install, import, construct. First, fetch the Claude API Go SDK from your shell:

```bash
go get github.com/anthropics/anthropic-sdk-go/v2
```

Next, import that same path and create the client, which is the object you send requests through:

```go
import "github.com/anthropics/anthropic-sdk-go/v2"

// inside your function
client := anthropic.NewClient()
```

Keep the `/v2` suffix in both places. In code, the package is referred to as `anthropic`. With no arguments, `anthropic.NewClient()` resolves credentials from the environment, so provide `ANTHROPIC_API_KEY`, `ANTHROPIC_AUTH_TOKEN`, or a profile from `ant auth login` before running the program.